**I've been guessing my prompt size from its character count before calling Claude with thinking turned on. Is there a proper way to get the number ahead of time, and then see what the call really used?**

Yes, the Anthropic Python SDK covers both. Before sending, call `client.messages.count_tokens` with the model and messages, then read `.input_tokens` from the result. After the request, the actual figures are in `response.usage.input_tokens` and `response.usage.output_tokens`. On Claude Sonnet 5.5 with extended thinking, the output figure includes the full thinking as well as the final answer.

```python
result = client.messages.count_tokens(model="claude-sonnet-5-5", messages=messages)
print(result.input_tokens)

response = client.messages.create(
    model="claude-sonnet-5-5",
    max_tokens=16000,
    thinking={"type": "adaptive", "display": "summarized"},
    output_config={"effort": "xhigh"},
    messages=messages,
)
print(response.usage.input_tokens, response.usage.output_tokens)
```

In the Claude Cookbook's example, the count taken beforehand and `usage.input_tokens` both came to 102.